**Q: We use server-managed settings with Claude Code. I'd like sessions to wait for a fresh copy before they start. Is there a way, and does it hit every session?**

Use `forceRemoteSettingsRefresh`. It blocks Claude Code's startup until server-managed settings are freshly fetched. It doesn't apply to every session: the block holds in sessions that fetch server-managed settings.

The key's scope is `Managed`, so it can only go in the managed settings your organization deploys. A developer's `~/.claude/settings.json`, the project's `.claude/settings.json` and `.claude/settings.local.json` are not valid places for `forceRemoteSettingsRefresh`.